An engineer on a real-estate listing generator has heard that paying more can make Claude API calls return sooner. Her finance partner allows the cost of each listing to double at most, and she needs to know whether a given option stays under that ceiling.

A paid latency lever, such as fast mode or hedged requests, is evaluated by setting two numbers side by side: today's cost per task and what the lever would add. The added cost comes from the lever's live documentation page. The two together show whether the lever fits the cost limit.

Her ceiling matches one of the choices in the `/claude-api latency-optimize` workflow, "Up to double today's cost", meaning total cost per task stays within twice today's. Once that limit is set, the workflow asks nothing more about it. It says whether each paid lever fits and gives its price.